On a factory floor, a tablet app answers operators' questions and gives up if no text arrives within a short wait. Most replies start in time, but those that a second model wrote after the first declined sometimes trip the cutoff.

The delay comes from server-side fallback, the beta Messages API feature (`fallbacks` field, `server-side-fallback-2026-07-01` beta) that reruns a refused request inside the same API call. When the requested model refuses before producing any output, the time to first byte, meaning the wait until the response starts arriving, includes that declined attempt.

The tablet's cutoff should leave room for the declined attempt plus the fallback model's start. Later turns may avoid the extra wait: for about 1 hour, sticky routing can send further requests in that conversation straight to the fallback model, skipping an attempt that is likely to be declined.